**The `thinking` field on Claude Sonnet 5**

The `thinking` field of a Claude API request controls whether the model thinks before answering. Leaving it out on Claude Sonnet 5 runs the request with adaptive thinking, which is on by default for this model. Claude Sonnet 4.6 treated the same omission differently and ran without thinking. Thinking is switched off entirely on Claude Sonnet 5 by passing:

```text
thinking: {type: "disabled"}
```